**Trimming a field list that grew too long**

For a bike shop's booking tool, Hannah has Claude Opus 5 read customer messages and return JSON. To be safe she asked for a dozen fields, including the customer's mood and the bike's color, although her app reads only two of them. She now wants replies that arrive sooner and cost less.

Hannah uses structured outputs, the Claude API feature in which a JSON schema sent in `output_config` lists the wanted fields and the type of value in each, such as text or a number. That schema should include only the fields the app needs, because extra fields make Claude's replies slower and more expensive. Her trimmed schema in Python keeps just two:

```python
BOOKING_SCHEMA = {
    "type": "object",
    "properties": {
        "service": {"type": "string"},
        "rush": {"type": "boolean"},
    },
    "required": ["service", "rush"],
    "additionalProperties": False,
}
```